# Escalation paths compared: L2, Engineering, Product and Leadership

Five escalation paths are defined in the customer-escalation skill of Anthropic's customer-support plugin: L1 → L2, L2 → Engineering, L2 → Product, Any → Security and Any → Leadership. L1 is frontline support, and L2 is senior support. The table compares the four paths other than Security.

| Path | From → to | Used when | Escalation includes |
|---|---|---|---|
| L1 → L2 | Frontline support → senior support or technical support specialists | The issue needs deeper investigation, specialized product knowledge or advanced troubleshooting | Ticket summary, steps already tried, customer context |
| L2 → Engineering | Senior support → engineering team for the relevant product area | Confirmed bug, infrastructure issue, code change needed, system-level investigation | Full reproduction steps, environment details, logs or error messages, business impact, customer timeline |
| L2 → Product | Senior support → product management | Feature gap causing customer pain, design decision needed, workflow doesn't match customer expectations, competing customer needs require prioritization | Customer use case, business impact, frequency of request, competitive pressure (if known) |
| Any → Leadership | Any tier (usually L2 or a manager) → support leadership or executive team | High-revenue customer threatening churn, service level agreement (SLA) breach on a critical account, cross-functional decision, policy exception, PR or legal risk | Full business context, revenue at risk, what's been tried, specific decision or action needed, deadline |

The Engineering and Product paths both start at senior support and both ask for business impact. They differ in the rest of the material: engineering receives technical evidence, while product management receives the use case and how often the request comes up. Among these four, only the Leadership path can start at any tier.